Mei manages marketing for an online furniture store and wants help building new ads across formats. Her worry is that an assistant might switch something on and start spending before she has looked at it.

The Adspirer Social Ads plugin for Claude, made by Adspirer, builds campaigns on both of her platforms. On Meta (Facebook and Instagram) it can build image, video, carousel and Advantage+ catalog campaigns. On TikTok it builds video campaigns.

Two rules address her concern. New campaigns are created paused, so a fresh build does not start running when it is made. Every spend change needs the user's approval. Mei can therefore ask for a carousel campaign on Meta and a video campaign on TikTok, find both paused, and approve any change to spending herself.